**Verifying that a requested path stays in the memory directory**

Matching the `/memories` prefix is one safeguard, but `/memories/../../secrets.env` passes it while pointing elsewhere. The follow-up is to turn the path into its canonical form and test whether that form still lies inside the memory directory. Your language's built-in path security utilities suit this work; in Python they are `pathlib.Path.resolve()` and `relative_to()`:

```python
from pathlib import Path

root = Path("/memories").resolve()
target = Path("/memories/../../secrets.env").resolve()
target.relative_to(root)  # fails: target is outside root
```

Both steps are suggested path traversal protections for the application code that executes the Claude API's client-side memory tool.